An aquarium-maintenance company's developer sketches a change log for the notes that its agent keeps on each tank. The plan is one history table per note, dropped whenever the note is removed. A colleague points out that the history of a decommissioned tank would disappear exactly when someone asks about it.

Memory stores in Claude Managed Agents (beta) already record this history and avoid that gap. Each time a memory is mutated, the platform writes a memory version, an immutable record whose ID begins with `memver_`. The store owns these versions, not the individual memory, so deleting a tank's note leaves its versions in place and the audit trail still covers it. Retention is limited: a version is kept for 30 days after it's written and might be deleted later, except for the recent versions of a live memory.